**Short-answer review: where a ZDR arrangement stops**

**1. A request with the web fetch tool succeeds for an organization with zero data retention (ZDR). What does that show about its Business Associate Agreement (BAA)?**
It shows nothing. ZDR arrangements don't block features that a BAA fails to cover, so success isn't proof of coverage. Web fetch is ZDR eligible, is marked "No" for HIPAA, and appears as not covered in the HIPAA Implementation Guide.

**2. Which document settles coverage before protected health information (PHI) is sent?**
The signed BAA is the official authority. Check the HIPAA Implementation Guide (trust.anthropic.com/resources) in addition to the Claude API feature eligibility tables, since ZDR eligibility and BAA coverage are different things.

**3. An organization on legacy zero data retention (Legacy ZDR) submits work to `/v1/messages/batches`. Which retention applies?**
Batch processing is marked "No" for ZDR, so the data it handles is outside the arrangement and follows the feature's documented policy, 29-day retention. Under Legacy ZDR and under Enterprise Frontier Safeguards ZDR (EFS ZDR, in beta), the API shouldn't be relied on to block a "No" feature unless the Details column says otherwise. Here the column does add something: under EFS ZDR, or with Anthropic Human Review off, the Batch API refuses new batches for some organizations.

**4. A feature is rated "Yes" in the platform features table. Is the rating valid in Claude Managed Agents?**
It isn't, because the table reports eligibility in the Messages API. Features are listed there when they relate to both products, although some are available in only one. Within Managed Agents, the sole eligible combination is self-hosted Managed Agents under Legacy ZDR, and no feature is eligible for HIPAA readiness.